**Troubleshooting Claude Managed Agents sessions in Python**

These entries assume a session started through the Anthropic Python SDK's `beta` namespace:

```python
session = client.beta.sessions.create(
    agent={"type": "agent", "id": agent.id, "version": agent.version},
    environment_id=environment.id,
    async_tools={"type": "enabled"},
)
print(session.id, session.status)
```

**A tool call is paused.** Look at the agent's permission policy. With `"permission_policy": {"type": "auto"}`, calls can stop for approval, and your event-stream loop is what responds. For unattended runs, respond with `deny`. Approving every paused call with `allow` is never the right fix.

**The agent does not use the web.** Inspect the agent's `agent_toolset_20260401` entry. Toolset-wide values such as `enabled` and `permission_policy` sit in `default_config`, but individual tools are configured by `name` in `configs`:

```python
"default_config": {"enabled": True, "permission_policy": {"type": "auto"}},
"configs": [
    {"name": "web_fetch", "enabled": False},
    {"name": "web_search", "enabled": False},
],
```

Here the web tools are off even though the default is enabled. Change an entry to `True` only if the job as described needs the web. General-purpose and open-ended jobs keep both off, and the user should be told how to switch them on.

**The trace link points at the wrong workspace.** A session's trace is at `https://platform.claude.com/workspaces/default/agents/sessions/{session.id}`. That address suits a key in the Default workspace. For a key in any other workspace, substitute the workspace ID for `default`, and take the final segment from `session.id`.